When a goal stays uncertified, the proved pieces still belong in the body of `proof.md`, with their proofs, most general first and before the account of what is open. Three kinds qualify: settled natural special cases, exact reformulations or reductions of the goal phrased as theorems, and identifications of the goal or its open core with a named known statement. In `/math-proof:siege` (math-proof plugin) this demand is inserted into the DRAFT BRIEF only in the FULL tail when the round count R has reached the escalation round ESC_ROUND; otherwise its slot, `{PARTIALS}`, is empty.